Newly hired, Sofia needs to understand three unrelated parts of a web application, and she has been asking Claude Code about them one after another.

Because the investigations are independent, Claude Code can spawn multiple subagents to work simultaneously. A subagent is a helper with its own context window. Each one explores its area independently, and Claude then synthesizes the findings. Sofia can prompt:

```text
Research the authentication, database, and API modules in parallel using separate subagents
```

Parallel research has a cost. When subagents complete, their results return to the main conversation, so many subagents that each return detailed results can consume significant context there. Each subagent also spends tokens of its own while it runs. If Sofia's research grows too large for one context window, separate sessions suit it better, with Claude passing findings between them.